**Q: So Rakuten judges its AI coding tools purely by how fast they produce code, right?**

That's not how Yusuke Kaji, General Manager of AI for Business at Rakuten, describes it. In Anthropic's case study on Rakuten's use of Claude Code, he named speed and ROI (return on investment) as the key metrics, but he tied success to delivering value to customers: "We measure success by how quickly we can deliver value to customers, not just how fast AI can write code."

Kaji also set a goal broader than automation. "It's about multiplying what each team can achieve, not just automating existing tasks," he said.